After you copy a project or move it somewhere else, git can still associate a worktree directory (a separate checkout used for an isolated session) with a different location. If you then give Claude Code that worktree's name, for example with `claude --worktree feature-auth`, the directory for the name is linked elsewhere as far as git is concerned. Claude Code reports this with one of two equivalent errors: `is a leftover worktree` or `belongs to a different repository`.